Before letting his team use a new connection for buying cloud products, an IT administrator named Marcus writes up an inventory of every action it exposes. He needs the exact names and an exact count.

The AWS Marketplace plugin for Claude, which gives access to AWS Marketplace from within Claude, lists 11 tools on its Claude marketplace page:

```
ask_aws_marketplace
generate_aws_marketplace_file_upload_url
get_aws_marketplace_uploaded_files
delete_aws_marketplace_uploaded_file
get_aws_marketplace_recommendations_report
get_aws_marketplace_comparisons_report
get_aws_marketplace_evaluation_report
delete_aws_marketplace_conversation
get_aws_marketplace_solution
get_aws_marketplace_related_solutions
search_aws_marketplace_solutions
```

Every name contains `aws_marketplace`, which makes the tools easy to pick out in his inventory. Sorted by their opening verb, six begin with `get`, two with `delete`, and one each with `ask`, `generate` and `search`. Marcus can copy these eleven names into his document as the full set that the listing shows.